A travel booking startup has two features to ship. One is a chat assistant that has to reason about itineraries while a customer waits. The other tags thousands of short hotel reviews, where the team mostly cares about getting through the pile quickly and cheaply.

The Claude API offers a model for each need. Claude Sonnet 5.6 (`claude-sonnet-5-6`) is intended for tasks that need both speed and intelligence, which describes the assistant. Claude Haiku 5.5 (`claude-haiku-5-5`) is intended for fast, cost-effective tasks, which describes the tagging. The choice goes in the `model` parameter, as this Python SDK call for the tagger shows:

```python
import anthropic

message = anthropic.Anthropic().messages.create(
    model="claude-haiku-5-5",
    max_tokens=1024,
    messages=[{"role": "user", "content": "Tag this review: Great pool, slow check-in."}],
)
print(message)
```

The assistant's request has the same shape with `model="claude-sonnet-5-6"`.